Eight types of area are worth finding on every slide of a pitch deck template before filling it. At the top are title or header placeholders and subtitle or definition areas, plus a logo placeholder that is usually top-right. Main content goes in content boxes, sometimes with label sidebars, alongside table placeholders, spaces for charts or visuals, and metric callout boxes. Footnote/source bars run along the bottom. This scan is Step 1 of template analysis in the Content Mapping Reference, which guides Claude in the pitch-deck skill of Anthropic's Pitch Agent plugin (anthropics/financial-services).